`AnalyticsArtifactGroupBy` is the type in the Claude platform's organization Analytics API that names a dimension for grouping artifact activity. It has three values:

```
AnalyticsArtifactGroupBy = "product" or "rbac_group_id" or "user_id"
```

When `group_by[]` is set to one of them, each `AnalyticsArtifactActivity` row, which covers one (`artifact_type`, `is_shared`) bucket on a given day, is further split by the flat group keys. The counts in a split row are scoped to that cut.